# `git rev-list` and the unpushed count in `stop-hook-nudge.sh`

`git rev-list` gives `stop-hook-nudge.sh`, the reference Stop hook for Claude Code self-hosted runners (public beta, Team and Enterprise), its count of unpushed commits:

```sh
unpushed=$(git -C "$d" rev-list HEAD --not $base --remotes=origin --count 2>/dev/null) || unpushed=0
```

Here `$d` is the project directory, and `$base` is `FETCH_HEAD` when that exists or empty otherwise. The count covers commits on HEAD not reachable from `FETCH_HEAD` or an `origin` remote-tracking ref, which works for init+fetch checkouts, clone-based checkouts and a detached HEAD. With neither reference point, the script stays silent to avoid a false positive on a read-only turn.